A research engineer named Tomás works in two places. On some days he uses the Claude extension in VS Code; on others he opens Claude Desktop and connects to his lab's compute server over SSH. His sessions get long, and he wanted to know whether they would be summarized during his breaks in both tools.

The Claude changelog says they will. Idle compaction, which summarizes a conversation of 200K tokens or more once it has been idle for about an hour, also runs in the VS Code extension and in Claude Desktop's Code tab. Within the Code tab it covers two kinds of session: those on the user's own machine and those over SSH. Tomás's remote work on the lab server falls in the second group, and anything he runs locally in the Code tab on his laptop falls in the first.